Two colleagues in `#marketing-analytics` open the same Claude settings page for their channel. Dana sees an option to add a tool. Luis sees only the list of tools already connected and suspects a bug.

Nothing is broken. In Claude Tag, connectors (credentials that let Claude act in a tool) can be added from a channel's Configure page as well as from organization settings. The option to add one appears there only for people who can manage Claude's setup for that channel or for the whole organization. Channel managers can manage setup for their assigned channels, so Dana, who manages this channel, gets the option.

Other channel members, Luis included, see the channel's connectors on the Configure page but can't add one. He needs to ask Dana or someone who manages Claude's setup for the organization.